Who decides whether a paused Claude Managed Agents tool call may run? The application does. A Java client using the beta Managed Agents API can put the question to a person or evaluate a rule of its own, then send the outcome as `BetaManagedAgentsUserToolConfirmationEventParams.Result.ALLOW` or `Result.DENY`. When nobody is attending the run, as in an overnight job, the answer should be deny. This logic can sit in one developer-written function, for example `approve(event)`, called from the stream loop for each paused call.